A customer of a home Wi-Fi troubleshooting assistant pastes the router's admin address, `http://192.168.1.1`, and later a manufacturer's link to a page that has been removed. The app shows "site down" both times, which is wrong for the router. The Claude API's web fetch tool separates the two cases by error code.

The router address gets `url_not_allowed`, meaning the URL was blocked. Blocks come from domain filtering rules (`allowed_domains`, `blocked_domains`, or the organization's settings) or from Anthropic-side restrictions, such as private addresses, `robots.txt`, and URLs that appear to hold a credential the developer didn't provide. The removed page gets `url_not_accessible`, meaning the fetch failed with an HTTP error. The developer reads `error_code` in the `web_fetch_tool_result` block, since both failures arrive within a 200 response, and shows a separate message for each.